Marisol, a wedding photographer, paid for a Claude plan at the start of her busy season, barely opened it for three weeks, and assumed she could get the money back the way she would return an unused lens. Before she asks, she needs to know the default rule: payments for paid Claude plans are non-refundable.

Three exceptions exist. A payment can be refunded where Anthropic's Consumer Terms of Service expressly provide for it, where the law requires it, or in a case of fraud. Marisol's next step is to read the Consumer Terms of Service and see whether her payment is defined there as refundable. If it is, she can choose "Claude Refund Request" in Claude's support messenger, where the prompts check her eligibility.